**Q: Curious about something. Our Go monorepo uses `propagation.TraceContext{}` in two services that call Claude, and the code looks totally different in each. Is one of them wrong?**

Both can be correct, since there are two ways to use it. A service built on the Anthropic Go SDK registers it as the OpenTelemetry propagator, which the SDK needs in order to send the `traceparent` header:

```go
otel.SetTextMapPropagator(propagation.TraceContext{})
```

A service that calls the Claude API without the SDK, through raw HTTP or another client, uses it directly to inject the active span's trace context into the request headers:

```go
propagation.TraceContext{}.Inject(ctx, propagation.HeaderCarrier(req.Header))
```

Check which kind of client each service uses. The SDK-based one should have the registration line, because OpenTelemetry for Go registers no propagator by default. The other should inject into `req.Header` using the `ctx` of its active span.